# How to turn on the GitHub connector in Claude Desktop on 3P using GitHub CLI sign-ins

Claude Desktop on 3P (third-party) ships with a bundled GitHub connector. Administrators enable it through the `managedMcpServers` managed-configuration key, with an entry whose `server` field is `github`. The in-app configuration window lists this entry type as **GitHub**. The steps below cover the setup without a GitHub OAuth app, in which each person's GitHub CLI (`gh`) sign-in is used instead.

**1. Update the app everywhere.** Older versions drop a GitHub entry that has no `clientId`, so update devices before you deliver the entry.

**2. Add the entry and leave `clientId` out.**

```json
{
  "name": "github",
  "server": "github"
}
```

For github.com, `host` stays blank. For GitHub Enterprise Server, set `host` to your instance's base URL. A `host` that includes a port needs a `clientId`, so an instance reached that way cannot use this approach.

**3. Have people sign in to the CLI first.**

```sh
gh auth login
```

People on GitHub Enterprise Server add the `--hostname` option to that command.

**4. Have people press Connect.** Because the entry has no `clientId`, **Connect** asks whether Claude may use the person's `gh` sign-in.

Consider what that consent grants before you roll it out. Claude receives all of the access that the CLI sign-in has, within the limits of three entry settings: `toolsets`, `readOnly` and `toolPolicy`. Any narrowing that you want in this setup has to come from those fields.